Each row in a water-treatment contractor's transcript viewer should carry a small badge saying whether its data feed is mature, and the developer needs the mapping behind the badge.

Coverage in the Compliance API session endpoints, which serve Claude Enterprise organizations, varies by product, and `product_surface` identifies the product in each response.

Stable coverage applies to Cowork (`cowork` and `cowork_remote`), Claude Code (`claude_code`), and Claude for Microsoft 365 (such as `office_agents/excel`).

Beta coverage applies to `claude_science` (the Claude Science desktop app), `claude_in_chrome`, `claude_tag`, `claude_projects`, and the Google add-in values `office_agents/google_docs`, `office_agents/google_sheets`, and `office_agents/google_slides`.

The `office_agents` prefix spans both groups, so the badge logic has to read the suffix instead of matching on the prefix.